Replicant MCP, the Android MCP server listed in the Claude marketplace, includes five tools whose names point to ADB or to emulators. Four of them begin with the `adb-` prefix, and the fifth begins with `emulator-`. Their exact names are:

```
adb-device
adb-app
adb-logcat
adb-shell
emulator-device
```

These five are part of the 14 tools that the server provides.